A developer at a hotel group is building a weekly summary email for IT managers. One line reads "nobody queried the data this week" whenever the count of recorded lookups against the Compliance API is zero.

That line claims more than the Activity Feed can support. Most calls to the Compliance API produce a `compliance_api_accessed` activity, which records who queried compliance data and when. Some calls leave no activity at all, and this includes calls that succeed. An empty stretch in these activities therefore does not show that compliance data went unqueried.

The summary can still use the records that exist. It queries `GET /v1/compliance/activities` with `activity_types[]=compliance_api_accessed` and lists what comes back, reading `actor.api_key_id` where `actor.type` is `api_actor`. For a week with no results, accurate wording is "no access activities were recorded."